**Q: I'm new to the Anthropic Terraform provider and found a data source called `anthropic_beta_tunnel_certificate`. What kind of certificate is that, and how does it relate to the gateway I run?**

It represents a CA (certificate authority) certificate that is attached to a tunnel. The gateway in your network has its own server certificate, and that server certificate must chain to the CA certificate attached to the tunnel. What the data source describes is therefore the authority at the top of that chain rather than the gateway's server certificate itself. The data source belongs to the Anthropic Terraform provider, installed from the source address `anthropics/anthropic`. The provider is in public beta, and breaking changes that require updates to your configuration may occur as development continues.